A help-desk technician at a university gets a ticket: a lecturer wants to know what became of the ask for one particular integration with Claude. The technician cares about that one tool and has no use for the whole queue.

Get Connector Request, an endpoint in the beta Connector Requests API on the Claude platform, fits the job. It retrieves the organization's Connector Request for one directory connector, where a Connector Request is the record of members asking for that connector. The connector's identifier goes in the path:

```
GET /v1/organizations/connector_requests/{directory_connector_id}
```

The technician replaces `{directory_connector_id}` with the identifier of the directory connector that the lecturer named. The lookup is keyed by connector, not by person. To see the members who asked, a separate endpoint adds `/requesters` to the same path.